**Session hit its spending cap mid-task. I tried queuing a smaller `user.define_outcome` and the Claude Managed Agents API rejected it. Is my payload malformed?**

The session's state is enough to explain the rejection. A Managed Agents (beta) session paused at its budget (`budget_reached`) accepts only settle events, and a chained `user.define_outcome` isn't one, so it returns a 400. A steering `user.message` gets the same 400 there.

That restriction also applies when the session is waiting on your client (`stop_reason: requires_action`). With async tools, a steering `user.message` is usually accepted at `requires_action`. This allowance covers the steering message at `requires_action`, not a new outcome and not a budget pause.